**I'm new to security automation and keep seeing "tool calls" mentioned. How many investigations did eSentire's AI run, and what were the tool calls actually doing?**

Anthropic's case study reports that eSentire's Atlas platform, which runs Claude Opus 4.6, carried out over 120,000 autonomous investigations across its full customer base in 12 months. Each investigation averaged 44 tool calls. A tool call is a step in which the agent uses an outside system to gather or connect evidence. At eSentire those steps included querying threat intelligence, correlating signals across SIEM (security information and event management) and endpoint telemetry, analyzing identity activity, reconstructing attacker behavior across process and network data, and connecting findings across workflows.